Hana works an IT help desk. An employee reports no noise suppression in the company's embedded Zoom meetings, although the web team insists that the server sends the right headers. Background noise suppression in the Zoom Meeting SDK Web requires SharedArrayBuffer, a shared-memory web API. For the case where headers are present but SharedArrayBuffer is still unavailable, the Zoom plugin's SharedArrayBuffer guide says the cause is possibly Chrome older than version 92 or other browser limitations. It lists three fixes. Hana can update the browser to the latest version. She can check whether the employee is browsing in incognito, since some extensions can interfere. She can also verify that both headers are present: COOP (`Cross-Origin-Opener-Policy`) and COEP (`Cross-Origin-Embedder-Policy`).